**Q: Where are `citations: null` and `text: null` coming from on my compaction block? I never added them.**

A plain `model_dump()` adds them. This happens in the Anthropic Python SDK when code calls `client.messages` and converts content blocks to dictionaries itself, and the Claude API rejects a `compaction` block with those extra null fields.

For on-demand compaction (beta), the recommended route is `client.beta.messages` with `betas=["compact-2026-09-04"]`, passing the response's content back directly as `{"role": "assistant", "content": summary.content}`, where `summary` is the compaction response. If you stay on `client.messages` and serialize by hand, switch to `to_dict()` or `model_dump(exclude_none=True)`. The block has to return to the API exactly as it arrived, with its `signature`.